**Q: I've got a job that runs for three days. Can I have Workload Identity Federation mint a Claude API token that lasts the whole run?**

No, the ceiling is 24 hours. The federation rule (the resource that maps your identity provider's JWT to a service account) sets the minted token's lifetime through `token_lifetime_seconds`. Accepted values run from 60 to 86,400, and the default is 3,600, or one hour. Three days would be 259,200 seconds, which is out of range.

A long job doesn't need a long token, though. The SDK reruns the token exchange before the current token expires and sends the token on every request, so your application code keeps calling the Claude API as usual.